Review, ownership and hiring are the three things that broke at Anthropic, according to the description of a recorded Code with Claude session on running an AI-native engineering organization. To keep shipping, the company had to rewrite some of its norms, and the talk went through those changes alongside the breakages. The speaker was Claude Code's Director of Engineering, Fiona Fung.